**List Agents (`GET /v1/agents`)**

List Agents is an endpoint in the Managed Agents beta of the Claude API. It is called with the HTTP method `GET` on the path `/v1/agents`, and it responds with the agents as a paginated list. Each response carries one page of agents in a `data` array, along with a `next_page` cursor for retrieving the following page.

```bash
curl https://api.anthropic.com/v1/agents \
    -H 'anthropic-version: 2026-10-21' \
    -H 'anthropic-beta: managed-agents-2026-04-01' \
    -H "Authorization: Bearer $ANTHROPIC_API_KEY"
```